**Design note: sensitive content in Claude-made iOS widgets**

Home Screen widgets that Claude creates on request in Claude for iOS, a beta feature for Pro, Max, and Ultra plans, come with several protections for sensitive content. Each one has a limit worth knowing before you rely on it.

**Private values on a locked device.** Two things must both happen for a value to be hidden. Claude has to mark it as private, which it tries to do for values such as money, health, and messages, and some can slip past. You also have to turn off Lock Screen Widgets in Settings > Face ID & Passcode, because iOS conceals marked values only in that case. With the setting left on, the marking hides nothing.

**Passwords and identifying numbers.** Claude is instructed not to display passwords or bank, card, or government ID numbers in a widget. That is an instruction, and it is not a guarantee: text arriving from a connected app (a connector) can still show one.

**Requests already sent.** Whatever the widget has sent to Claude in a request, including the safety checks Claude can run on a widget's actions, is retained under Anthropic's data retention practices. Deleting the widget doesn't remove those requests.

**Reporting.** A widget can be reported from either of two starting points. Open it in Artifacts, or tap it on the Home Screen somewhere outside its buttons. From there, tap "···" and choose "Report content."